`X-IDENTITY-HEADER` is the request header for managed identity token requests on Azure App Service, Functions and Container Apps. Set it to the value of `IDENTITY_HEADER`, send the request to the URL held in the `IDENTITY_ENDPOINT` environment variable, and use `api-version=2019-08-01`. The result is the Microsoft Entra JWT that the workload exchanges with Anthropic for a Claude API access token. The Azure Instance Metadata Service (IMDS) cannot be reached on these three platforms.

```text
URL:         value of IDENTITY_ENDPOINT
Header:      X-IDENTITY-HEADER: <value of IDENTITY_HEADER>
API version: api-version=2019-08-01
```